"Not every model is good at everything," said Deepak Dhanak, explaining why his company, after thousands of experiments, chose to be a deterministic platform that holds an opinion on which model to use and when. His co-founder, CEO Vishal Virani, said that offering users a model choice would increase cost, so several models are combined for different purposes to optimize cost and speed. Dhanak is co-founder and COO of Rocket, the Claude-based website generator profiled by Anthropic.